Claude for commerce is an open-source blueprint, kept in the GitHub repository anthropics/commerce-agents, for building two commerce agents on Claude. Its shopping agent is used by customers inside your app. Its merchant agent serves the people running the store, who may be the business's own operations staff or the sellers on its platform. The blueprint is a reference implementation meant to be forked and adapted. It is neither a supported product nor a hosted service.